**Reusing the same questions in later Claude smart reports**

Someone who runs a similar analysis of a team's Claude usage more than once doesn't need to rewrite the setup each time. Both the questions and the custom insights (per-session questions whose answers the report tallies) can be saved together and picked again for another report. In smart reports on Claude Enterprise plans, the button for this is "Save as template," found under Report template, and what it produces is a custom template.